**Q: I came across "viaNexus vAST" while browsing Claude plugins. What is it?**

viaNexus vAST is a listing in the Claude marketplace that connects AI workflows to viaNexus, a financial data marketplace. Through it, an AI workflow gets prices, news, fundamentals and global macroeconomic data, which viaNexus delivers directly from the provider partners it works with. The listing has an "Add to Claude" button. Its description calls those partners "trusted" and sums up the goal as delivering compliant, normalized stock, corporate action and financial market data directly to AI workflows.